**A customer relinks after your unlink failed**

Picture an unlink call that fails with `503`, followed by the customer linking again. In Linked billing, a Beta Service under Claude Platform OAuth, backoff and retry is the answer for the status check (`GET /v1/user_profiles/{id}`), but repeating `POST /v1/user_profiles/{id}/unlink` within a day would end the new connection too. After a day, a repeat can return `200` with an empty list and leave leftovers unrevoked. To finish off only the earlier connections, take each `connection_id` you held before the failure and send a revocation request for it.